An interactive fiction game keeps one long story going with Claude over many play sessions. To keep the history manageable, the developer wrote a script that chops off the oldest scenes. The game calls Claude through the Converse API on Amazon Bedrock.

Compaction on demand is a candidate to replace that script: a request asks for a summary, and later requests continue from it. On Bedrock's `bedrock-runtime` endpoint the feature is in beta and limited to supported models.

The choice of API matters here. Compaction on demand has to be called through the InvokeModel API, and Converse is not a route to it. The game must move these calls to InvokeModel and send the `compact-2026-09-04` beta. The developer should also check that the game's model appears under Amazon Bedrock (`bedrock-runtime`) in the availability list for compaction on demand.